**`apiKey()` and `authToken()` with their properties and variables**

These are the credential options of the Anthropic Java SDK, and neither has a default.

| Builder method | Accepts | System property | Environment variable |
| --- | --- | --- | --- |
| `apiKey()` | Developer API key | `anthropic.apiKey` | `ANTHROPIC_API_KEY` |
| `authToken()` | Access token, such as one from Workload Identity Federation | `anthropic.authToken` | `ANTHROPIC_AUTH_TOKEN` |

Within a row, the system property overrides the environment variable. For a credential set outside code, still prefer the environment variable to a `-D` flag, because other users of the computer might be able to read the command line.